Review which organizations are linked to your Verification Portal profile before you accept the Enterprise Frontier Safeguards (EFS) terms on Claude Platform, where EFS is in beta. Each eligible one begins recording activity along with your own, and organizations that you link later can be included too. Once a Claude Console organization has EFS, its team can't stop this by switching it off. The feature that turns on and does the recording is the Compliance API.